**I'm new to SPIRE. Production already federates with the Claude API, and we just stood up a staging trust domain. Do I only need another rule?**

You need another issuer first. Every SPIRE trust domain has its own signing keys and its own OIDC Discovery Provider, the helper that publishes those keys. A federation issuer is the registration that tells Anthropic's Workload Identity Federation where those keys come from, so each trust domain gets a separate one:

```json
{
  "name": "spire-staging",
  "issuer_url": "https://oidc-discovery.staging.example.com",
  "jwks": { "type": "discovery" }
}
```

After that, create the staging rule with `issuer_id` set to the new issuer's `fdis_...` ID. A federation rule should be bound to the issuer that owns the SPIFFE IDs it matches, so rules for `spiffe://staging.example.com/...` IDs go on the staging issuer and production rules stay on the production one.